**`PermissionDenied`**

`PermissionDenied` is a TypeScript-only hook event in the Claude Agent SDK. The SDK calls its callback when auto mode denies a tool call, and this includes denials made without a classifier verdict. The callback can log the denial or tell the model that it may retry. One limit applies: Claude Code ignores `retry: true` for no-verdict denials.